A system design audit and a data-flow review were the two checks that one early tester cited when judging whether a model could match the quality expected from a higher tier. The model held up on both, and the tester said it reached that higher-tier standard. That tester was Epic, the model was Claude Sonnet 5.5, and the assessment appears as a customer testimonial on the Claude Platform page from Anthropic.